**Can my parser assume there will never be a full fetch result once I've excluded them?**

No, it has to handle them. With Claude's web fetch tool on `web_fetch_20260318` or later, `"response_inclusion": "excluded"` removes only the results that a completed code execution call consumed in the same response. Two kinds of result ignore the setting and always come back complete:

1. Results of direct calls, where Claude invoked web fetch itself instead of from code execution.
2. Results from code execution calls that paused before completing.

The API returns these in full so that you can send them back in your next request. Your code should therefore still expect `web_fetch_tool_result` blocks and keep them for that follow-up request.